Claude reasons about a question, asks to call a tool, and the application runs it. When does that reasoning enter the prompt cache? On the Claude API, the answer is the next send: as the application submits the tool's output, the history so far is cached, and the thinking blocks within it are part of what is stored. The trigger for caching in a tool loop is therefore the request that has the tool results.